`programs.efs.features.data_retention_exemption.status` is the field of a retrieved Claude API user profile that holds the data retention exemption status. It shows whether Anthropic approved a vendor's customer (an end customer) for zero data retention (ZDR). When the end customer is approved, the value is `"active"` and that part of the response looks like this:

```json
{
  "programs": {
    "efs": {
      "features": {
        "data_retention_exemption": {
          "status": "active"
        }
      }
    }
  }
}
```